**Which model served it, and under what category?**

Investigating a declined Claude API call comes down to two details: the category of the refusal and the model that handled the request. An application can record these itself from `stop_details.category` and `model`. Both details can also be read from the request's span, which is available through API tracing on Claude Platform.